Marta maintains a desktop training app written for .NET and wants to add live video sessions without rewriting it in C++. She asks whether Zoom's Windows video library can be driven from C#.

It can. The Zoom Video SDK for Windows is a C++ library with a C++/CLI wrapper for .NET applications, and the video-sdk/windows skill in the partner-built Zoom plugin (anthropics/knowledge-work-plugins) gives this C# quick start:

```csharp
using ZoomVideoSDK;

var sdkManager = new ZoomSDKManager();
sdkManager.Initialize();
sdkManager.JoinSession("my-session", "jwt-token", "User Name", "");
```

The order is to import the `ZoomVideoSDK` namespace, create a `ZoomSDKManager`, initialize it, and then join. The strings passed to `JoinSession` are placeholders, so Marta swaps in her own session name, JWT token and display name. C# applications need .NET Framework 4.8 or later.